# Specification: a small reader for Claude Messages API output

**Purpose.** A team script will read Claude's replies from two producers and pull out the answer and the token counts. Both producers run on a laptop where the developer has signed in with `ant auth login`, the sign-in command of the `ant` CLI.

**Producer 1: cURL without an API key.** The access token from the CLI sign-in goes in as a bearer token. The URL, the body and the other two headers match those of an API-key request.

```bash
curl https://api.anthropic.com/v1/messages \
  -H "content-type: application/json" \
  -H "Authorization: Bearer $(ant auth print-credentials --access-token)" \
  -H "anthropic-version: 2026-10-21" \
  -d '{"model": "claude-opus-5-6", "max_tokens": 1000, "messages": [{"role": "user", "content": "What is a haiku?"}]}'
```

**Producer 2: the CLI**, which prints the JSON response.

```bash
ant messages create --model claude-opus-5-6 --max-tokens 1000 \
  --message '{role: user, content: "What is a haiku?"}'
```

**Requirements**

- One code path serves both producers, because they yield the same fields.
- The reader expects an object whose `type` is `"message"` and whose `role` is `"assistant"`.
- It treats `content` as an array of blocks rather than a string. The answer is the `text` value of a block whose `type` is `"text"`.
- It records `model`, `id` (for example `msg_013mHbppMPd2PrVJzGMZPt2D`) and `stop_reason`.
- It accepts `null` in `stop_sequence` and `stop_details`.
- It reads `input_tokens` and `output_tokens` from inside `usage`.

**Test fixture.** The quickstart's sample reply serves as the first case, with `"stop_reason": "end_turn"`, two `null` stop fields, 21 input tokens and 305 output tokens.